An academic support instructor keeps seeing student-made cards with a heading on the front and half a page of text on the back. She looks at how the flashcards skill in the law-student plugin (anthropics/claude-for-legal) avoids this, and finds four card-writing rules.

First, each card holds one concept, so "Elements of negligence" becomes 4 cards, not 1. Second, the front is a question rather than a topic: "Negligence duty" is bad, while "What are the four elements of negligence?" is good. Third, the back is a rule, not a paragraph, and an answer that needs a paragraph is split into multiple cards. Fourth, every card cites where it came from, so the student can re-check the rule during drill. The skill's `--generate` mode builds cards under these rules.